The Common Failures table in the pitch-deck skill of Anthropic's financial-services GitHub repository pairs recurring slide problems with fixes for Claude to apply when populating PowerPoint templates. Four of its rows concern text. Unstructured text dumps are broken into bullets using ✓, × and •. Inconsistent bullets are fixed by defining a style once and applying it to all of them. Inconsistent fonts across boxes are fixed by standardizing boxes at the same hierarchy level. Poor contrast between text and background calls for auditing every text element.